An online furniture shop lets an agent look up orders and issue refunds. Lookups should go through freely, but the owner wants a staff member to sign off before money moves. The developer's current safeguard is a sentence in the system prompt asking the agent to check first.

Permission policies in Claude Managed Agents turn that wish into a setting. They control what happens to each tool call, with three possible treatments: the call is allowed, it waits for your approval, or it is checked by the server. The policies cover the agent's built-in tools, its MCP tools and its custom tools.

The shop can have order lookups allowed and refund calls held for approval. Whether the refund tool is a custom tool or comes from an MCP server, it falls within what permission policies govern.